# Worked Example: Revenue Entries for One Customer Contract

Suppose a customer pays in advance for a service, and later receives a second deliverable that is billed on delivery. This hypothetical case applies the revenue guidance of the journal-entry-prep skill in the Finance & Accounting plugin of Anthropic's anthropics/knowledge-work-plugins repository.

**Analyzing the contract.** The skill says to recognize revenue based on performance obligations and delivery, following the ASC 606 five-step framework for contracts with customers. The preparer identifies the distinct performance obligations in the contract, determines the transaction price including any variable consideration, and allocates that price to the obligations. Revenue is recognized as or when each obligation is satisfied.

**Booking the entries.** The skill's three typical revenue entries each apply at a different point.

- The advance payment is deferred with a debit to cash or accounts receivable and a credit to deferred revenue.
- As the prepaid service is performed, the previously deferred amount is recognized with a debit to deferred revenue and a credit to revenue.
- The second deliverable creates a new receivable, so accounts receivable is debited and revenue is credited.

**Supporting each entry.** Contract-level detail is kept for audit support. Each of the three entries also needs the seven items that the skill requires of any journal entry. The memo explains clearly and specifically what is recorded and why. Calculation support shows how the amount was derived. Source documents are cited, here the contract reference or invoice number, while other entries might cite PO numbers or a payroll register. The remaining four items are the accounting period, the preparer's identity and date, evidence of review and approval per the authorization matrix, and a reversal indicator that says whether the entry auto-reverses and on what date.